**Progress notes from Claude Opus 4.8 run too long for the narrow activity panel in my app. What do I change?**

Change the prompt. When the user-facing updates that Claude Opus 4.8 writes during long agentic work are miscalibrated for your use case, whether in length or in content, describe explicitly what you want and provide examples. For a narrow panel, that could read:

```text
Keep each progress update to one short sentence that names the step just finished and the next step.
Example: "Parsed the config files; now checking the test suite."
```

The same remedy applies in the other direction. If updates are too thin or cover the wrong things, spell out what belongs in them and show Claude Opus 4.8 a sample.